The head of support at a subscription software company wants to know what share of incoming questions an automated agent might close on its own. She needs two numbers for her forecast: a realistic starting point and a ceiling.

Anthropic's guide "Building effective AI agents" gives both for Intercom's Fin AI agent, which is powered by Claude. The guide reports resolution rates of up to 86%, with human-quality responses, across over 25,000 customers. It also reports an average resolution rate of 51% out of the box, which means before any customization.

The two figures measure different things. The 51% is an average for an uncustomized setup, and the 86% is an upper figure marked "up to." For a first-month estimate she would lean on the 51% average and treat 86% as the top of the reported range.